To see an organization's Claude Tag Slack workspaces, a client issues `GET /v1/organizations/claude_tag/slack_workspaces`. In Anthropic's Rust SDK that request yields `Page<BetaClaudeTagSlackWorkspace>` and is made by `list(SlackWorkspaceListParams)`. One workspace lives at `/v1/organizations/claude_tag/slack_workspaces/{id}`, where `GET` reads it and `POST` changes it, each producing a `BetaClaudeTagSlackWorkspace`. The read is `retrieve(SlackWorkspaceRetrieveParams)` and the change is `update(SlackWorkspaceUpdateParams)`. All three belong to the beta resource `client.beta().organization().claude_tag().slack_workspaces()`.

```rust
// params is a SlackWorkspaceListParams
client.beta().organization().claude_tag().slack_workspaces().list(params).await
```